**Switching workflow orchestration on or off during a Claude Code session**

You can start or stop Claude's orchestration of dynamic workflows, a setting named ultracode, from inside a Claude Code session. One route uses the keyboard: open the `/effort` slider, hit `Tab` so the **Ultracode** toggle flips, and confirm with `Enter`. That toggle needs v2.1.284 or later. The typed route for disabling it, which has the same version requirement, is `/effort ultracode off`. To enable it for the current session, type `/effort ultracode`.